**The minimal plugin pattern: recommended uses**

The minimal plugin pattern is a Claude Code plugin made of a bare manifest and a single command, shown in `minimal-plugin.md` of the plugin-structure skill (plugin-dev plugin, anthropics/claude-plugins-official). Under the heading "When to Use This Pattern," the skill recommends it for four cases: quick prototypes, single-purpose utilities, learning plugin development, and internal team tools with one specific function. Its illustration of the pattern is the `hello-world` sample.